Suppose an agent on Claude Managed Agents overwrites a useful document in its memory store, the beta collection of text documents kept across sessions. The developer can trace what was written and recover the content from an earlier point in time. This works because each change to a memory, meaning a single document in the store, is captured in an immutable record called a memory version.